`builtinToolPolicy` decides what happens to a shell command that gets no verdict from the inference provider's review in **Manual** mode, in the Claude tab of Claude Desktop on 3P with Amazon Bedrock (19.39161.1 or later). By default the command runs. Claude can still refuse it if the request's content prevented the review, for example because the request was too long. With `Bash` set to `"ask"`, Claude asks the user first.